Budgeting a model-based review of 900 eval cases is simple: expect about 900 cheap-model calls, since each case is examined in isolation. That cost should be offered to the user and approved first. Every call uses a tight audit prompt, with field names adjusted to match the eval's schema, and returns a structured verdict for aggregation, for example:

```
{"case_id": "...", "flags": {"ambiguous": {"flagged": bool, "reason": "..."}, ...}, "overall": "ok" | "review" | "broken"}
```

In audits of Claude API evals, this technique is the per-case LLM auditor, used for sets beyond a few hundred items.